The Anthropic Economic Index connector in claude.ai takes ordinary questions about AI use in the economy. Anthropic gives two examples of what a user can ask Claude with it: which occupations use AI the most, and what kinds of tasks teachers use Claude for. The first compares occupations with one another, while the second looks at the tasks within a single occupation.